The Claude for Legal dashboard template in Anthropic's claude-for-legal repository offers three chart types:

- **Risk distribution** is a bar chart of counts by severity, used for findings, issues and flags.
- **Category breakdown** is a pie or stacked bar of counts by type, used for OSS (open-source software) licenses, contract types and matter categories.
- **Timeline** is a Gantt-lite chart or sorted table of dates in order, used for renewal registers, deadline trackers and closing checklists.